**My alert rule treats every attestation as "control satisfied." A colleague says a `status` of `accepted_risk` breaks that assumption. Who's right?**

Your colleague. An attestation is a person's recorded statement about a security control, and that statement doesn't have to say the control is in place. In an `org_security_control_attestation_updated` activity from the Compliance API Activity Feed, `status` holds the attestation's value. `accepted_risk`, named Accepted risk, means the control is not in place and the organization accepts the risk.

```json
{
  "control": "directory_sync_enabled",
  "action": "attested",
  "status": "accepted_risk"
}
```

This excerpt says someone recorded an attestation for `directory_sync_enabled` and stated that the organization accepts going without it. Have your rule check `status` rather than the mere presence of an attestation.